# Turning off features in the Claude for M365 add-ins

When an organization deploys Claude for Excel, PowerPoint, Word, or Outlook through a third-party platform such as Amazon Bedrock or an LLM gateway, its admins control individual features with one configuration key, `disabled_features`. The key holds a list of slugs, which are short names for features. It can be delivered in two forms. In the manifest it is a comma-separated parameter, and one list applies org-wide. From a bootstrap endpoint it is a JSON array, such as `["thumbs", "skills.authoring"]`, and the list can vary by user. A slug the add-in does not know is ignored, which makes it safe to list one from a newer add-in version on an older deployment.

Three slugs have simple effects. `addin.access` is the kill switch: with it set, the add-in refuses to run. `thumbs` blocks response feedback, meaning the thumbs up and down controls and the prompt that follows them. `file.upload` stops users from attaching files to the conversation.

Other slugs are best learned together with what they leave alone. `skills.authoring` prevents users from creating, editing, or uploading skills, yet skills that an admin provisioned still run.

`web_search` and `code_execution` are independent of each other. Setting `web_search` takes away the built-in web search and web fetch tools, whose queries Anthropic's search provider serves, and it also removes the web search toggle that users see. Code execution continues. Setting `code_execution` takes away server-side code execution, in which Claude runs Python in a sandbox outside the user's device. Attached files then remain in the add-in and are read there. Web search continues, and so does the code that Claude runs inside the add-in to read and edit the open document.